# Symptom: a JSON upload is sent as `application/octet-stream`

**Applies to:** the Anthropic TypeScript SDK (`@anthropic-ai/sdk`), `client.files.upload()`.

**The failing code**

```typescript
import fs from "node:fs";
import Anthropic from "@anthropic-ai/sdk";

const client = new Anthropic();
await client.files.upload({ file: fs.createReadStream("/path/to/file") });
```

**Cause.** The call is valid, since `fs.ReadStream` is an accepted upload form alongside `File`, a `Response` from the built-in `fetch`, and the value returned by `toFile`. A stream has no content type of its own, though, and the SDK labels every untyped upload `application/octet-stream`.

**Fix 1: wrap the stream.** Import the `toFile` helper, await it, and name the type in its options:

```typescript
import Anthropic, { toFile } from "@anthropic-ai/sdk";

await client.files.upload({
  file: await toFile(fs.createReadStream("/path/to/file"), undefined, {
    type: "application/json"
  })
});
```

The same helper handles data that is already in memory as a `Buffer` or `Uint8Array`:

```typescript
await client.files.upload({
  file: await toFile(Buffer.from("my bytes"), "file", { type: "text/plain" })
});
```

**Fix 2: construct a typed `File`.** Where the web `File` API exists, set `type` at construction:

```typescript
await client.files.upload({
  file: new File(["my bytes"], "file.txt", { type: "text/plain" })
});
```

**Related case: the type is unexpected but no stream is involved.** When a `File` or a `Response` is handed over directly, the SDK sends the content type that the object already has. With `file: await fetch("https://somesite/file")`, for instance, the type on the fetched response is what goes to the Claude API. Inspect the object's own type first. The two places where you pick a type yourself are the `type` option of `toFile()` and the `type` option of `new File()`.